Development builds and release builds call for different credentials when a Swift app reaches Claude through Claude for Foundation Models (beta; iOS, macOS, visionOS and watchOS 27). A workspace-scoped Developer API key, given as `.apiKey("YOUR_API_KEY")`, suits development only, since anyone could extract it from the released app and spend on your account. The release build uses App Attest or sends its traffic through your back end. You make that choice in the `auth:` argument of `ClaudeLanguageModel`, here with the proxy mode:

```swift
ClaudeLanguageModel(
  name: .sonnet5,
  auth: .proxied(headers: ["X-App-Token": "..."]),
  baseURL: URL(string: "https://api.example.com/claude")!
)
```